An organization owner at a parks department wants staff to ask Claude about their Outlook mail and shared files. She opens the settings, finds fields asking for two IDs, and has no idea where they come from.

The Microsoft 365 connector for Claude Desktop in Claude for Government is set up in two parts, and the form is the second. First, someone with administrator access in Microsoft Entra ID registers an application in the agency's Microsoft tenant. Then an organization owner or tenant administrator enters that application's details on the **Microsoft 365** card on the Config page.

If she does not manage Entra herself, she needs three things from the person who does:

- the **Application (client) ID**
- the **Directory (tenant) ID**
- which Microsoft cloud the tenant is in

Both IDs appear on the registered application's **Overview** page.